**Alter Domus's Claude platform is purely an internal thing for employees, correct?**

Not entirely. At the time of Anthropic's case study, Alter Domus was taking the service directly to clients. It described an AI assistant to let clients ask questions of their own fund data and get answers from the source, along with a tool that reads and routes incoming client email. The fund administrator also planned to begin piloting, in Q4 2026, agents that start process steps on schedule and escalate the exceptions. Each of these products sits on the same governed platform, built on Claude and running on Amazon Bedrock, as its internal tools.